An on-call engineer for a ski resort's guest messaging service is logged in to a bare server with no language runtime installed. She has temporary AWS credentials and needs to see whether Claude answers from there.

cURL can sign a request to Claude in Amazon Bedrock on the `bedrock-mantle` endpoint. The `--aws-sigv4` option names the region and service, `-u` carries the access key pair, and the session token travels in the `x-amz-security-token` header:

```bash
curl https://bedrock-mantle.us-east-1.api.aws/anthropic/v1/messages \
  --aws-sigv4 "aws:amz:us-east-1:bedrock-mantle" \
  -u "$AWS_ACCESS_KEY_ID:$AWS_SECRET_ACCESS_KEY" \
  -H "x-amz-security-token: $AWS_SESSION_TOKEN" \
  -H "content-type: application/json" \
  -H "anthropic-version: 2026-10-21" \
  -d '{
    "model": "anthropic.claude-opus-5-5",
    "max_tokens": 1024,
    "messages": [
      {"role": "user", "content": "Hello, Claude"}
    ]
  }'
```

The JSON body holds `model`, `max_tokens` and `messages`, as on the Claude API. Her AWS account needs Bedrock model access enabled for the model she names.